**Q: I'm planning to write a parser for the files Claude Code's `/export` creates so I can feed conversations into my tooling. Good approach?**

`/export` is the wrong input for that, because it produces a rendered transcript for a person to read. Claude Code has four interfaces that give scripts structured data, and you choose by what triggers the script:

- **A one-time run:** `claude -p` with `--output-format json` or `stream-json`.
- **A follow-up question to an existing session:** `claude -p --resume` with the session ID.
- **Session events:** the `transcript_path` field that hooks and status line commands receive as input.
- **A TypeScript or Python app that embeds Claude:** the Agent SDK, which delivers each message programmatically.

Depending on the interface, you get a JSON result from a run, a path to the session's transcript file, or a live stream of events.